A moving company's developer wants to try a quote-request prompt with cURL today and run the same check in the build pipeline next week. Which credential goes in each?

On her laptop, the `ant` CLI sign-in supplies it. `ant auth print-credentials --access-token` prints the access token from that sign-in, and cURL sends it to the Claude Messages API as a bearer token, along with the version header:

```bash
curl https://api.anthropic.com/v1/messages \
  -H "content-type: application/json" \
  -H "Authorization: Bearer $(ant auth print-credentials --access-token)" \
  -H "anthropic-version: 2026-10-21" \
  -d '{
    "model": "claude-opus-5-6",
    "max_tokens": 1024,
    "messages": [{"role": "user", "content": "Summarize: two-bedroom move on Friday, one piano."}]
  }'
```

The pipeline is a different case. A workload, such as a CI job, uses a token from Workload Identity Federation instead of the CLI sign-in token. There is also a third option: a developer who has a Developer API key can send that key in place of the token.